**Q: I want to call Claude straight from my web page's front-end JavaScript using Anthropic's npm package. Is that allowed, or does it only work on a server?**

It's possible, but it is turned off unless you opt in. The Anthropic SDK for TypeScript (`@anthropic-ai/sdk`) disables web browser use by default to avoid exposing your secret API credentials. Browser support is enabled only when you explicitly set `dangerouslyAllowBrowser` to `true`.

Weigh that exposure before changing the setting, since enabling browser support removes the default that protects your key. Anthropic's API key best practices article on support.anthropic.com covers keeping keys safe and secure. The SDK is intended for server-side TypeScript or JavaScript applications, so you can also leave the default alone and call the Claude API from a supported runtime such as Cloudflare Workers.